**I've done collections for years, and friendly reminders often drop the details that matter. Does a Gentle email from invoice-chase leave anything out compared with a Firm one?**

The core details stay the same in every tone. Whether a reminder from the invoice-chase skill in Anthropic's Small Business plugin is Gentle, Neutral or Firm, its body includes five things: the invoice number or numbers, the total amount due, the original due date, the days overdue, and a payment link or payment instructions. Each email also has one call to action, never two. What differs in the body is a tone-specific addition: an acknowledgment sentence for Gentle, a deadline sentence for Firm, and nothing extra for Neutral.